At his office, all of Anders's outbound traffic goes through a proxy. He asks Claude Code to listen to a supplier's live shipment feed over a WebSocket, and the attempt fails with `could not resolve <host>`, showing the supplier's hostname.

The failing piece is a WebSocket watch from the Monitor tool, which lets Claude follow a feed in the background. The fix is to have the proxy look up the hostname. Anders restarts Claude Code with this environment variable set:

```bash
export CLAUDE_CODE_PROXY_RESOLVES_HOSTS=1
```

This needs Claude Code v2.1.319 or later, so he checks his version before restarting.

One caution applies behind a proxy: Claude Code doesn't check the address the proxy finds, so a watch can reach a private, link-local, or cloud-metadata address unless the proxy blocks it.